**Q: Rivet event-driven backend in the Zoom plugin for Claude: which skills?**

Four of them. For its "Rivet Event-Driven API Orchestrator" use case, a Node.js backend that pairs webhook event handling with Zoom REST API actions, the partner-built Zoom plugin lists this skill chain:

- `rivet-sdk`
- `oauth`
- `rest-api`
- `team-chat`

The list appears in that order under the guide's "Skill Chain" heading, starting with `rivet-sdk` and ending with `team-chat`. The plugin lives in the anthropics/knowledge-work-plugins repository on GitHub. Note that `team-chat` is the only skill in the chain named for one of the Zoom surfaces, although the same guide also mentions Meetings, Users, Phone and the Video SDK API as surfaces you might compose.